**Q: A teammate told me that once the Common Room compose-outreach skill finishes its drafts, it drops the contact straight into a sequence. True?**

A: No. The skill's rule is to enroll only when the seller asks to send or enroll, and it states "Never enroll unasked." What follows the drafts is a short block of signal notes, 2–4 sentences in which Claude explains which signals were used and why, any assumptions, and alternative angles. Claude then makes an offer, worded in the skill as "Want me to enroll [Name] in a sequence with this angle?" The enrollment step begins only if you ask for it.